Craft's plugin for Claude, on the Claude Marketplace, has eight tools related to collections. By name they fall into three groups: one tool for listing collections, three for collection schemas (create, get, update) and four for collection items (get, add, update, delete). The identifiers are written as follows:

```
collections_list
collectionSchema_create
collectionSchema_get
collectionSchema_update
collectionItems_get
collectionItems_add
collectionItems_update
collectionItems_delete
```